# Effort levels and fast mode on Claude Fable 5.2

Claude Fable 5.2 always runs with adaptive thinking, and on the Messages API the effort parameter is the control for how deeply it thinks. A fixed thinking budget is not an option: `thinking: {"type": "enabled"}` with `budget_tokens` returns a 400 error, as does `thinking: {"type": "disabled"}`.

The model supports all five effort levels, which in ascending order are `low`, `medium`, `high`, `xhigh` and `max`. The API defaults to `high`. That default is also the recommended place to begin, since most of the gain in capability has already arrived at that level.

The two levels above the default have narrower purposes. The `xhigh` level suits the hardest long-running coding and agentic work, and the step up should follow a measured gain over `high`. The `max` level is held back for two situations: finding the ceiling of what Claude Fable 5.2 can do, and the rare task for which neither time nor tokens matter.

Fast mode is a separate feature with its own platform list. For Claude Fable 5.2, it is offered in Messages API requests on four platforms: the Claude API, Claude Models on Google Cloud (Anthropic managed), Claude Models on Google Cloud (Google managed) and Claude in Microsoft Foundry. Foundry has two particulars. Fast mode there applies to deployments hosted on Anthropic, and it has a model ID of its own, `claude-fable-5-2-fast`. Claude Mythos 5.2, which has the same capabilities as Claude Fable 5.2, also offers fast mode in Messages API requests.